**I'm moving file contents out of my re-rendered system prompt so Claude's preserved thinking survives. Can every file just go in an appended system message?**

No. Appending keeps the history unchanged, which is what the Claude API's prefix check on replayed `thinking` blocks requires, but the right place depends on who controls the file and who trusts it.

- A file that you alone control can go in a `role: "system"` message. No other file belongs there.
- A file your user expects Claude to follow can go in a user message.
- A file or stored memory your user wouldn't expect Claude to trust goes only in a `tool_result` block.

The last rule covers the first version of that content too, so don't place it in the opening message and send only the updates as tool results.